**Q: PR Steward pushed a fix to my pull request, yet the Claude Code Review check still counts the bug. The title reads "Code review skipped: PR Steward's own push". Why are the numbers stale?**

Under that title, Code Review didn't review the push, so the severity counts on the `Claude Code Review` check run are copied from the last review. PR Steward can push its own fix for an Important finding, which means the copied counts can include findings it has since fixed. They also omit any problems in the commits that Code Review skipped.

To update the counts, comment `@claude review` on the pull request. If your CI gates merges and you want those commits reviewed before the merge, have the job fail when the title is `Code review skipped: PR Steward's own push`.